**We send long prompts to Claude and record them in traces. Is there a cap on how much content the Anthropic SDK puts in an OpenTelemetry span, and can we change it?**

Each span has a content limit of 0.75 MB by default, and you can change it. Set the environment variable `ANTHROPIC_OPEN_TELEMETRY_TRACES_MAX_CONTENT_BYTES`, or use the option in code. Python calls it `traces.max_content_bytes`. In TypeScript, Java and PHP it is `traces.maxContentBytes`, in C# `Traces.MaxContentBytes`, in Go `option.WithOpenTelemetryTracesMaxContentBytes()`, and in Rust `Traces::max_content_bytes()`. When you pass the `open_telemetry` option to the client, include the limit there. Leaving it out gives you 0.75 MB, even if the environment variable is set.